YMCA South Australia reported time savings from Claude in its customer case study. Key users saved 10–15 hours per week across analysis, document production and communications, with that time redirected from production work to strategy and community impact. The nonprofit also saw branded template production cut from 2–3 hours to 20 minutes.